Substantially greater resistance to prompt injection (malicious hidden instructions aimed at an AI agent) since November 2025 is what Anthropic claimed for Claude when it made Claude in Chrome generally available in August 2026. November 2025 was when it first described its defenses for browser use. One method behind the claim is feeding each attack that beats a current model back into training, so that later models and deployed safeguards learn to recognize it. Those attacks, gathered from real-world monitoring, external red-teamers and internal automated attackers, make up Anthropic's growing library of prompt injection attacks.